**Q: Apart from a header comment, are there recommended ways to annotate the body of a Claude Code slash command?**

There are three in-line documentation patterns in `documentation-patterns.md`, a reference file of the plugin-dev plugin's command-development skill: commented sections, inline explanations and decision point documentation. All three use HTML comments within the command's Markdown. Commented sections label the parts of a complex multi-step command. Inline explanations sit beside individual steps and say why those steps exist. Decision point documentation marks a place where the command pauses for the user and explains why it can't continue automatically. One line from each example:

```markdown
<!-- SECTION 1: VALIDATION -->
<!-- Test status ensures we don't deploy broken code -->
<!-- DECISION POINT: User confirms configuration -->
```